**Why a web search can come back empty while bash works**

Picture an agent that writes files and runs shell commands without trouble, yet gets nothing from the web. The two kinds of tool run in different places. In Claude Managed Agents (beta), file writes, bash commands, and most other tool calls execute inside the session's sandbox, while web search and web fetch execute outside it. Running outside does not exempt them from `limited` networking: the environment's `allowed_hosts` list covers them too, so an empty list yields no search results and no pages until the needed hosts are added.